# How to size a redline under the `/ip-clause-review` skill

A redline is a marked-up edit proposed to the counterparty's draft. The `/ip-clause-review` skill in Anthropic's claude-for-legal repository (ip-legal plugin) instructs Claude to make each one at the smallest possible granularity, because it views a redline as "a negotiation artifact, not a rewrite." By the skill's account, swapping out an entire clause is aggressive, makes the counterparty re-read all of it and throws away drafting that was fine. Surgical edits signal specific asks and are faster to read, understand and accept.

To follow the rule, take the smallest edit that achieves the playbook position:

1. Replace a word before a phrase, as in "twelve (12)" → "twenty-four (24)".
2. Replace a phrase before a sentence, as in "paid by the Buyer" → "paid and payable by the Buyer".
3. Restructure a subclause before replacing the sentence, for instance by adding "(a)" and "(b)" to split a compound condition.
4. Replace a sentence before replacing the clause.
5. Replace a whole clause only when the counterparty's version is so far from your position that surgical edits would be harder to read than a fresh draft.

When you reach the fifth option, say so in the transmittal. The skill supplies wording: "We've replaced §8.2 rather than marking it up because the changes were extensive. Happy to walk you through the delta."

License scope shows how much a short edit can carry. The skill notes that a license to "use" a deliverable is narrower than one to "use, modify, and create derivative works," so the grant must be checked against what is being licensed. If the broader rights were intended, inserting those few words closes the gap and leaves the rest of the clause intact.